# Four mistakes to avoid when an MCP tunnel credential leaks

These errors concern leak responses for MCP tunnels in Claude Enterprise.

**Deleting the old Secret too early, or the wrong Secret.** On a Helm install where you store the connect token yourself, the replacement token goes into a new Secret. Before removing the old one, print the Secret that each pod reads:

```bash
kubectl -n mcp-tunnel get pods -l app.kubernetes.io/instance=mcp-tunnel,app.kubernetes.io/component=gateway \
  -o jsonpath='{..env[?(@.name=="TUNNEL_TOKEN")].valueFrom.secretKeyRef.name}'
```

Proceed only when the new name is the sole name in the output. Delete the Secret that held the leaked token, and leave the `mcp-tunnel` Secret alone. An install with another name uses it in place of `mcp-tunnel`.

**Replacing a revoked CA before the tokens.** When the tunnel's certificate authority (CA) turns out to be revoked and a connect token leaked, calls fail until the CA is replaced. The order is still tokens first: deploy the new connect tokens, then replace the revoked CA.

**Choosing steps from the Beta badge.** On a research preview tunnel in claude.ai, the **Beta** badge doesn't identify the procedure. Read the banner or the token on the tunnel's page instead.

**Stopping after the archive.** For a tunnel whose banner says "This is a beta tunnel," revoking the Tunnels API keys, removing the connectors, permanently archiving the tunnel, and contacting your Anthropic account team may not finish the response. Possible exposure of a private key, cluster, or host calls for the compromised MCP tunnel response, which handles an exposed Owner's account too. If none of those three is at risk but an Owner's account could be exposed, secure that account and check each tunnel.